Anthropic's model for several teams contributing to a single agent shifts each team's ownership from agents to skills and tools. Domain reasoning can then be retrieved from knowledge bases, skills, and MCP tools. One small central team keeps ownership of the system prompt and of end-to-end quality, and that role involves vetting new skills, tools, and evals before they ship. The model appears in Diane Sarkis's October 22, 2026 article "Building agents: When to fold subagents into your main agent loop."